Tomás wrote a line in his project's CLAUDE.md telling Claude to run Prettier after every file edit. It usually works, yet every so often a file lands in review unformatted, and he has started rewording the line more forcefully in the hope that it sticks.

An instruction in CLAUDE.md is a prompt: in Claude Code it is followed most of the time, but sometimes it is not. A hook, which is a command that Claude Code runs at a set point in its lifecycle, makes the step happen every single time with no exceptions. Anything that must happen without fail belongs in a hook and not in a prompt.

Tomás should move the Prettier step into `settings.json` as a `PostToolUse` hook, the event that runs after a tool call completes, with the matcher `"Edit|Write"` so that it fires after Claude uses the Edit or Write tool.